**We made our chat tag required, so there shouldn't be any untagged spend. Why does the report still have null rows?**

Requiring the tag doesn't eliminate them. In the Usage and Cost Analytics API (beta, header `analytics-usage-cost-2026-08-24`), `tags.claude_apps` holds chat and session tag values, and some rows where it's `null` are expected even for a required tag.

One source is any chat or session that had no value for the tag, a group that includes every incognito chat. Another is usage from apps in which members can't set tags. These aren't the only causes: `null` rows also hold, for example, usage in a project that had no value for the tag and part of each claude.ai Research run's cost.